Given a Claude API prompt that fails to reuse cached content, should the developer add breakpoints or rearrange the prompt? If something volatile renders ahead of stable text, rearranging is the fix. Extra `cache_control` markers placed after the volatile value are all invalidated whenever it changes, since prompt caching is a prefix match. A prompt with correct content ordering, by contrast, gets most of its caching for free.